**Reading thread events and retiring a thread**

Following the events of one thread inside a Claude Managed Agents (beta) session can be done by listing or by streaming, using `sessions.threads.events.list` or `sessions.threads.events.stream` in Python and TypeScript. The threads themselves can be listed, retrieved or archived, but never deleted. Those three operations belong to `sessions.threads`, which the Go SDK spells `Sessions.Threads`.

```
client.beta.sessions.threads.events.list     # Go: Sessions.Threads.Events.List
client.beta.sessions.threads.events.stream   # Go: Sessions.Threads.Events.StreamEvents
client.beta.sessions.threads.list            # Go: Sessions.Threads.List
client.beta.sessions.threads.retrieve        # Go: Sessions.Threads.Get
client.beta.sessions.threads.archive         # Go: Sessions.Threads.Archive
```